**Claude Managed Agents and its four primitives**

Claude Managed Agents (CMA) is a hosted agent harness. The developer defines an agent by choosing a model, a prompt and tools. Anthropic then runs the agent loop, the tool execution and a sandboxed Linux container on the server side. Developers who prefer to build their own loop use the Messages API instead. CMA is meant for work that is long-running, asynchronous and stateful.

Four primitives make up the system:

- The **Agent** is a reusable, versioned configuration of model, system prompt, tools, MCP servers and skills, plus a multiagent roster. Its IDs look like `agent_…`.
- The **Environment** is where sessions run, either an Anthropic cloud sandbox or a self-hosted setup. Environments are not versioned.
- A **Session** is one running instance of an agent in an environment. It holds the conversation history and the sandbox state, and its ID looks like `sesn_…`.
- **Events** are messages that travel in both directions. The client sends `user.*` and `system.*` events and receives `agent.*`, `session.*` and `span.*` events.

An agent's configuration requires only `name` and `model`. The optional fields are `system`, `tools`, `mcp_servers`, `skills`, `multiagent`, `description` and `metadata`. A small configuration can therefore look like this:

```json
{"name": "report-writer", "model": "claude-opus-5-5", "system": "You write weekly reports."}
```

The primitives come into use in a fixed order during a minimal launch. The developer creates an agent, then an environment, then a session, and finally sends a user event or defines an outcome. From there the agent provisions a sandbox, runs the loop, executes tools and streams events. It emits `session.status_idle` when the work is done.